An empty trace view after adding Anthropic SDK tracing can come from ordering, installation, or the environment. The tracer provider may have been registered after the first call, the SDK may not be installed or upgraded as the tracing setup requires, or `ANTHROPIC_OPEN_TELEMETRY` may be `false`. A Java project can show a related failure, in which the registered provider receives no spans or the Claude API receives no trace context. There, a different dependency holds one library below version 1.57.0, and it must move to 1.57.0 or later: `opentelemetry-api`.